For a radio station's playout software, which has no programmatic interface, a developer has been inventing custom tools one by one: grab the screen, click here, press these keys. Each new scheduling task seems to need another homemade definition.

Claude Platform's computer use tool already covers this ground. It consists of 17 tools, through which Claude receives desktop screenshots and uses the mouse and keyboard. The computer toolset class in the Python and TypeScript SDKs runs it, in beta on select models through the Messages API. The developer still supplies the desktop and its driver.

The class takes three options: `configs` sets which members are enabled, `confirm` approves or refuses each call, and `tool_configs` (`toolConfigs` in TypeScript) sets fields such as `cache_control`. None can change after construction. `confirm` receives the tool and its input, not the screen, so it cannot tell what a given click does.